Whether a `user_actor` or a `system_actor` was behind an Anthropic Compliance API Security posture activity is preserved on the Open Cybersecurity Schema Framework (OCSF) 1.6.0 event by copying `actor.type`, as is, into `unmapped.actor.type`. The event's own `actor` attribute depends on a second step. It is carried by one of OCSF's optional attribute sets, called profiles, so the event lists that profile in `metadata.profiles`. The profile to add is `host`.